**`PluginOwnerType`, `PluginOwner` and `PluginActor` (Claude API)**

`PluginOwnerType`, `PluginOwner` and `PluginActor` are types in the organization Plugins resource of the Claude API, and each has two alternatives. `PluginOwnerType` is a string, either `"organization"` or `"user"`. `PluginOwner` is either `PluginOwnerOrganization` or `PluginOwnerUser`. `PluginActor` is either `PluginUserActor` or `PluginAPIActor`.

```
PluginOwnerType = "organization" or "user"
PluginOwner = PluginOwnerOrganization or PluginOwnerUser
PluginActor = PluginUserActor or PluginAPIActor
```